November 20 was the date Anthropic gave for a default-on switch on Enterprise plans, while Team plans already had the feature enabled by default at the time of the general availability announcement. Admins who want a different setting can go to Organization settings > Artifacts and change it whenever they choose. The feature these defaults apply to is Claude Data, the product renamed from Claude Dashboards.